Marisol runs the office for a small landscaping company. Every month she copies text out of documents on her laptop, pastes it into a chat window, copies the answer back, and then repeats the routine with information from a web page and from another tool her team uses. She wants to stop being the courier between all these places and give away the whole job instead.

Claude Cowork fits this need. It lets a person hand off a complete task to Claude, and Claude works directly with three things: the files on the person's computer, the tools the person has connected, and the browser. Marisol sets up folder access and connectors, then delegates the monthly job in Claude Cowork as one task. She reviews Claude's plan before it makes changes on her laptop.